An image and a password-protected Office file can both be uploaded to claude.ai, and neither yields a Microsoft Purview sensitivity label, but the Compliance API describes them differently. Anthropic doesn't read labels from images, so `purview_sensitivity_labels` has the `type` `not_applicable`. When a label couldn't be read, as can happen with that protected file, a damaged Office file, or an older-format one, the `type` is `unreadable`. Label reporting is in beta for Claude Enterprise organizations.